A biostatistician is handed two similar-looking gene tables from an RNA sequencing run. She has to test for differences between treated and untreated samples and needs to know which table belongs in that test.

Both tables are the key outputs of nf-core/rnaseq 3.22.2, according to the reference page in the nextflow-development skill of Anthropic's Bio-Research plugin. They are found in the `star_salmon/` folder of the results directory.

The file `salmon.merged.gene_counts.tsv` holds raw counts, and the reference names it as the input for DESeq2 or edgeR. This is the table she should load, as the reference's R example does:

```r
counts <- read.delim("salmon.merged.gene_counts.tsv", row.names=1)
```

The other file, `salmon.merged.gene_tpm.tsv`, holds normalized expression as TPM values. The word `counts` or `tpm` in the filename tells the two apart.